Cutting off a single agent without replacing a shared key, and following an individual agent's activity across an organization's systems, both become possible when every agent holds its own short-lived credential. Anthropic offers this through Workload Authorization Grant (WAG), an open standard built on OAuth, announced on December 8, 2026 as a public beta for Claude Tag and a private beta for Claude Managed Agents.